To simplify container startup, a developer building an invoice-matching agent plans to write each job's credential to a folder that all containers mount, and to print it while debugging.

Both steps break the handling rule for the work-item secret in Claude Managed Agents (beta) self-hosted sandboxes. This secret, `ANTHROPIC_WORK_SECRET`, is issued by Anthropic on the work item that a worker claims. It belongs to one session: it posts that session's events and reads and writes the memory stores attached to it.

Pass it only into the sandbox that serves that session. It must never be placed in:

- container images,
- shared volumes,
- logs.

For the invoice agent, the launcher should set `ANTHROPIC_WORK_SECRET` on the one container started for the claimed item, drop the common folder as a delivery route, and remove the debug print.